**Why would my self-hosted Claude Managed Agents server need list permissions on `*` in Amazon Bedrock? I thought invoke rights were enough, and I'd like to avoid the wildcard.**

The server reads Amazon Bedrock's model lists so that agents can use a model that's newer than the server's release. That lookup requires `bedrock:ListFoundationModels` and `bedrock:ListInferenceProfiles` on resource `*`, granted to the AWS identity that the server signs with.

You can turn the lookup off by setting `inference.list_models` to `false` in the server's settings file:

```yaml
inference:
  provider: bedrock
  region: us-east-1
  list_models: false
```

The server then skips reading the lists. If you later want a model that is newer than your server's release, you might need to add it to the server's settings.